Every refusal in a genealogy assistant triggers the same handler, which finds the user turn that caused the problem, drops it, and rebuilds the conversation. One day the handler fires in a long family-history session where the user's question was ordinary.

The assistant runs on message threads, the beta feature (header `message-threads-2026-08-12`) that holds a conversation on the server, and it lets the API write a summary at a token threshold. The handler should look for a `compaction` block in any response with `stop_reason: "refusal"`.

When that block is present, the summary is what was refused, and the API stored nothing. The normal refusal recovery, a new create request without the refused turn, exists because the API might already hold that turn. It does not apply to this case, so send these responses down a separate code path.